**The `anthropic.<resources>.<method>` span**

`anthropic.<resources>.<method>` is the general name pattern for OpenTelemetry spans that the Anthropic SDK emits for its request-sending methods. It applies to each such method that lacks a dedicated span definition of the sort that `anthropic.messages.create` has. Examples are `anthropic.models.list` and `anthropic.files.upload`. The source is the SDK, the kind is `CLIENT`, and the span has no children. Its parent is the application's current span at the time of the method call, or none if no span is current.